**My export script writes each Compliance API download straight to the path in `filename`. It comes from Anthropic's API, so it's safe, right?**

Treat it as untrusted. That applies to the `filename` field in the Claude Enterprise Compliance API's chat messages and Get file metadata responses, and equally to a name you decode from `filename*` in the download's `Content-Disposition` header. Before using the name as an output path, apply three checks:

1. Keep only the base name, discarding any directory portion.
2. Allow only characters that are safe on your filesystem.
3. Refuse any name that begins with `-` or `.`.